**Bundle attached directly, request still refused (Claude Tag)**

An admin may attach a bundle straight to a Slack channel and still see a federated connection's request refused. When that channel is a Slack Connect channel, or has a guest and falls under **Channel only**, check whether the request came from a routine, because direct attachment doesn't guarantee that Claude Tag allows a routine's request there. The remedy for a routine that keeps getting refused is a different channel: one without guests and not shared, with the bundle attached directly to it and the routine set up there.